**How users joined the August 2025 Claude in Chrome research preview**

On August 25, 2025, Anthropic opened a limited pilot of Claude in Chrome, a browser extension through which Claude acts inside Chrome on a user's instructions. Later updates say the extension is now generally available, so the steps below describe the original pilot.

**Step 1: Check the fit.** Anthropic was looking for trusted testers who met two conditions. They had to be comfortable with Claude taking actions in Chrome on their behalf, and their setups could not be safety-critical or otherwise sensitive.

**Step 2: Join the waitlist.** Sign-up for the research preview took place at claude.ai/chrome.

**Step 3: Install the extension.** Once a user had been given access, the extension could be installed from the Chrome Web Store.

**Step 4: Sign in.** The user then authenticated with their Claude credentials.

**Step 5: Choose sites with care.** Anthropic gave pilot users three recommendations:

- Start with trusted sites.
- Always be mindful of the data that is visible to Claude.
- Avoid using Claude in Chrome on sites that involve financial, legal, medical, or other types of sensitive information.

**Step 6: Read the safety guidance.** Anthropic directed users to a detailed safety guide in its Help Center.

The company also said it hoped testers would share feedback, so that it could keep improving both the capabilities and the safeguards of Claude in Chrome.